**We have a huge system prompt and dozens of tool definitions cached. Our router picks a top-level effort per request. On which Claude models does that put the cached prefix at risk?**

The risk to tools and system prompt applies to Claude Opus 5, Claude Sonnet 5, Claude Fable 5, Claude Mythos 5 and earlier models. On those, a change in top-level effort between requests can miss the cache for both. On other models, such as Claude Opus 5.5 or Claude Sonnet 5.6, the cached tools and system prompt are kept through the change.

Messages are a different matter: they can miss on every model when top-level effort changes. If the router needs to vary effort while keeping all three parts cached, appended per-message effort does that.